`amount`, inside `budget.max_list_cost`, counts minor units (cents) and takes the form of an integer string. It sizes the hard, list-priced spend cap on a Claude Managed Agents session (beta `managed-agents-2026-04-01`, raw HTTP). A value of `"2500"` means $25.00, and `"4000"` means $40.00.

```json
"max_list_cost": { "amount": "2500", "currency": "USD" }
```

The digits are quoted and carry no decimal point. USD is the only supported `currency`.